**Protected health information and the choice of organization for EFS**

Whether an organization can get Enterprise Frontier Safeguards (EFS), a beta offering, on Claude Platform on AWS depends heavily on its relationship to protected health information (PHI). Accepting the EFS terms is only half of the requirement. Anthropic must also have a record stating that the organization doesn't process PHI, and access arrives only when both exist.

The record is created by one of two routes. If the Verification Portal (portal.anthropic.com) asks about PHI, the admin follows its prompts. If the portal never raises the subject, the admin asks the Anthropic account team to add the record.

EFS and HIPAA readiness can't coexist in one organization, and the exclusion works in both directions. An organization that already has HIPAA readiness turned on can't get EFS. An organization that has the no-PHI record can't get HIPAA readiness.

A Business Associate Agreement (BAA) with Anthropic is a different matter from HIPAA readiness. On Claude Platform on AWS, a BAA alone doesn't prevent a company from using EFS. EFS is still not covered under the BAA, and PHI must not be sent to a workspace that uses EFS.

One combination needs special handling. When a company has a BAA and also a Legacy Zero Data Retention (ZDR) arrangement, EFS goes in a new organization. Such a company must not confirm that its current organization is free of PHI. The prohibition covers both routes described above: it shouldn't give that confirmation in the Verification Portal, and it shouldn't give it through the account team.